Mei has built websites for years but has never sent a single call to a language model. Her client uses Google Cloud and wants a chat helper that remembers earlier messages and shows its replies as they arrive. She needs the basics before anything else.

Her starting point is "Accessing Claude with the API", the opening module of the Claude Academy course "Claude with Google Cloud's Vertex AI". Its lessons run in this order: Accessing the API, Vertex AI Setup, Making a request, Multi-turn conversations, System prompts, Temperature, Response streaming, Controlling model output, and Structured data.

The first three lessons address getting a first call working. "Multi-turn conversations" matches the client's wish for back-and-forth chat, and "Response streaming" matches the wish for replies that appear progressively. The module closes with a quiz on accessing Claude with the API.